**Why is `cited_text` my whole document?**

*I'm new to the Claude API. I put an entire help article into one text block inside a `search_result` and enabled citations. I expected Claude to pull out the sentence it used, but each citation returns the full article. What went wrong?*

Nothing failed. That is the result of using one block. Search result citations refer to whole text blocks in the result's `content` array, and `cited_text` is the complete text of the blocks cited. When the array has a single block, that block is the only thing available to cite, so every citation of the result returns all of its text, with `start_block_index: 0` and `end_block_index: 1`.

For shorter quotes, break the article into several smaller text blocks within the same `content` array.